If an MCP tool call pauses for approval while agent toolset calls run freely, and you never configured either, you are seeing the API defaults of Claude Managed Agents (beta). MCP toolsets fall back to the `always_ask` permission policy; custom tools and the agent toolset fall back to `always_allow`. A request on Amazon Bedrock that names no policy for an agent or MCP toolset receives `auto` instead, with `always_ask` used wherever `auto` is unavailable.